By default, a Google service account credential in a Claude Tag Bundle has Claude act as the service account itself. Acting as a Google Workspace user instead takes two things: domain-wide delegation for the service account, granted by a Google Workspace administrator, and the user's email address. The address goes in the optional `subject` field of the `gcp_service_account_key` type in the beta Claude Tag API for Claude Enterprise organizations.